# Briefing: Phone Roles and Phone Plans in the Zoom Phone API

**Where the inventory lives.** The Zoom plugin at `partner-built/zoom-plugin` in Anthropic's knowledge-work-plugins GitHub repository documents Zoom Phone endpoints in `skills/rest-api/references/phone.md`. The file mirrors the OpenAPI document from Zoom's official API Hub and gives `https://api.zoom.us/v2` as the base URL. Tags group the operations: Phone Roles and Phone Devices hold 11 each, Phone Numbers holds 8, Provider Exchange and Provision Templates hold 5 each, Private Directory holds 4, and Phone Plans holds 2.

**Roles themselves.** Five of the 11 Phone Roles operations act on roles directly. `GET /phone/roles` lists them (`ListPhoneRoles`). `POST /phone/roles` duplicates a role, which its operation ID `DuplicatePhoneRole` reflects. The path `/phone/roles/{roleId}` accepts GET for role information (`getRoleInformation`), PATCH for updates (`UpdatePhoneRole`) and DELETE for removal (`DeletePhoneRole`).

**Members and targets.** The other six operations belong to two sub-resources, meaning paths nested under a role. Each one supports the same three methods:

| Method | `/phone/roles/{roleId}/members` | `/phone/roles/{roleId}/targets` |
|---|---|---|
| GET | `ListRoleMembers` | `ListPhoneRoleTargets` |
| POST | `AddRoleMembers` | `AddPhoneRoleTargets` |
| DELETE | `DelRoleMembers` | `DeletePhoneRoleTargets` |

**Plans.** Both Phone Plans operations are GET requests that return lists. `listCallingPlans` lists calling plans at `/phone/calling_plans`, while `listPhonePlans` lists plan information at `/phone/plans`.

**Before implementing.** The file notes that scope names are defined per operation and are frequently granular, and it advises checking the API Hub operation page for the exact scopes.